**Q: Has Anthropic written anything about healthcare companies actually putting Claude Tag to work?**

Yes. Anthropic published "How healthcare organizations use Claude Tag" on September 14, 2026, written by Camy Pearson, Maria Howe and Araba Koomson. Claude Tag, in beta at the time, brings Claude into Slack as a teammate. The article described three companies, Insight Health, Tennr and Medallion, that were building human-agent teams with it. It named three kinds of work that healthcare organizations were giving Claude Tag: triaging production alerts, maintaining internal tools, and answering questions about payer rules. Insight Health was the example for incident response, Tennr for internal tooling, and Medallion for payer expertise.